# What a pause means for session files on self-hosted Claude Managed Agents

On a self-hosted Claude Managed Agents server, pausing an agent interrupts its running sessions and refuses new work until the agent is unpaused. A pause also ends the sandboxes of the agent's sessions, including idle ones. Whether a session's files outlive that depends on where they are stored.

A session can have a `/workspace` volume, which is storage that can outlast the sandbox. When a session has no such volume, its files share the fate of the sandbox. Once the pause ends the sandbox, the files are gone, and unpausing doesn't bring them back.

Having a volume is not a guarantee either, because the pause leaves some volumes unprotected:

- **Terminated, archived, and deleted sessions.** These can lose their volumes at any time, whether or not the agent is paused.
- **Coordinators that you didn't pause.** A coordinator is an agent that uses the paused agent as a subagent. Pausing the subagent gives no protection to the coordinator's `/workspace` files.

Time is a further factor. Sessions have an idle limit, and idle time can keep counting during the pause. A session that has passed the limit can therefore lose `/workspace` soon after you unpause the agent.

When files matter, there are two ways to reach them and save a copy: take them out of the container or pod while it is running, or mount the session's volume read-only and read from there.